**Will Anthropic warn me if I empty `slab/` too early?** *I'm decommissioning our EFS bucket on Claude Platform and assumed there was a guardrail.*

There's no warning, and you would lose data. Before deleting an Amazon S3 storage destination for Enterprise Frontier Safeguards (EFS, in beta), let `slab/` and `media/` empty out on their own. Most of their contents leave a few days after the retention period ends for the last data sent there, and you shouldn't delete anything before that point. If objects remain afterward, delete them without a version ID. Then give the lifecycle rules at least 3 days after each delete to clear old versions and delete markers, which also count as contents.